The stepping-down method finds a cheaper Claude model and effort combination one notch at a time, checked against an eval of output quality. Start by sweeping effort on the current model. If `low` passes the eval, drop one model tier, reset effort to that tier's default, and sweep down again from there. When no cheaper tier exists, the lever is exhausted, and the right move is to say so instead of inventing another step.